Between site visits, the owner of a small landscaping firm wants to know which customers have paid and to log what he spent on supplies. He would rather type a plain sentence than click through menus.

BillingMart's MCP server, offered as a plugin in the Claude marketplace, is built for that way of working. It connects Claude to a user's BillingMart workspace, and the user can then manage billing and business records through natural language, meaning ordinary written requests. Once the plugin is added, the owner could write something like "Which of my invoices are still unpaid?" The records in question are the ones in his own BillingMart workspace, because that workspace is what the server connects to Claude.